A developer is writing the status badge for a code review bot that runs in Managed Agents. The badge should say "declined" when a safety classifier refused the agent's turn, and he needs one rule that decides it.

The rule uses the `session.status_idle` event, which arrives in the session's stream when a refused turn ends and the session goes idle. Two fields on it can carry the signal: `stop_details.type` and `stop_reason.type`. The turn counts as refused if either one is `"refusal"`, so the conditions are joined with "or". Each field can fail to show it: on a refused turn, `stop_reason.type` can be `"end_turn"`, and `stop_details` can be `null`. His code must also allow for that `null` before reading `type`. These streaming refusals in Managed Agents are in beta on the Claude API and Claude Platform on AWS, for all models.